# Where Claude Cowork does its work

Claude Cowork lets Claude carry out multi-step knowledge work on your behalf, and that work happens in the cloud. Tasks execute on Anthropic's servers inside an isolated environment, and sessions and files are stored with your Claude account. As a result, a task keeps going after you close your laptop, and the same session can be opened from any surface, whether desktop, web, or mobile.

Once you hand over a task, Claude moves through five stages:

1. It analyzes the request and creates a plan.
2. It splits complex work into subtasks when needed.
3. It runs code and shell commands in the isolated environment on Anthropic's servers.
4. It coordinates several workstreams in parallel if that suits the task.
5. It delivers finished outputs to the session, where you can preview and download them.

Some tasks depend on things that exist only on your own computer. Claude reaches those through the Claude Desktop app on that machine. Local file access, browser use, and computer use therefore require the Claude Desktop app for macOS or Windows to be open and connected, even though the session itself runs remotely. A session keeps running when the app is closed or the computer is asleep, but the app has to stay open whenever a task uses local files, your browser, or your computer.

Two further prerequisites apply to every session. Cowork is available only on paid Claude plans (Pro, Max, Ultra, Team, and Enterprise), and it requires an active internet connection throughout the session.